The Advanced tier of output filtering, the highest of three in Anthropic's guide "Zero Trust for AI agents", is human-in-the-loop approval for high-risk actions. It requires human review before an action with significant consequences is executed, presents clear descriptions of the intended actions, and logs approval decisions for audit. The guide adds that human-in-the-loop review is valuable at any tier and "absolutely necessary for high-risk actions."